Before a new model replaces an existing one at Hebbia, an AI platform for institutional finance, the two are compared head to head on a finance-specific benchmark. That test is deliberately difficult, and it measures more with each release so that it keeps up with improving models. As of July 2026, the group doing this work was Hebbia's applied AI research team, and the person leading it was Adithya Ramanathan.